**Q: People in our Claude Enterprise admin chat keep saying "local mode" and "the HIPAA configuration." What do those mean?**

The HIPAA configuration is an organization setting in Claude Enterprise. Once applied, it brings Claude Code (local mode) and Cowork (local mode) under your organization's Business Associate Agreement (BAA) with Anthropic. The organization's Primary Owner is the person who applies it.

"Local mode" means a session that runs on a member's own computer, in one of exactly three places:

- Claude Code in the terminal
- Claude Code in the Code tab of Claude Desktop
- Cowork in Claude Desktop

Running on the member's computer isn't enough to qualify. The Claude Code extensions for VS Code and JetBrains run there too, and they don't count as Claude Code (local mode).